Merging a tool invocation and its output into one record does not fit the trace format of the Claude API skill's hillclimb tooling. The call belongs in one entry, `{role: "tool_call", name, content}`, and the output in another, `{role: "tool_result", content}`. The reason is that the built-in adapter takes the trace as-is, treating it as a list of `Turn` objects from state schema v2. It looks for that list at `traces/<id>.json`.